**Q: Where do I set env vars and startup scripts for Claude Code cloud sessions, and what decides which network access they get?**

All three live in the cloud environment. Every Claude Code cloud session runs in one, and it is the saved configuration that controls network access, environment variables, and setup scripts. To change what sessions can reach or what runs at startup, you configure the environment.

If you have no environment yet, onboarding can set up one named **Default**, which has **Limited** network access. On Team and Enterprise plans, browser onboarding creates **Default** instead of showing the environment form when an Owner has turned on the Quick setup organization setting, which is off by default.